By Friday afternoon, a construction site manager has sat through several coordination calls. The notes from each one ramble, one meeting has an unhelpful title, and the building's owner wants a single account of the week.

The Meeting.ai plugin in the Claude marketplace, which lets users record, read, and share meeting notes with Claude, includes a skill for this kind of request: `meeting-ai-edit-notes`. According to the plugin's listing, it is used when someone wants to edit, rewrite, tighten, or restructure the notes of a Meeting.ai meeting, to rename a meeting, or to combine several meetings into one summary, weekly digest, or project recap.

All three of the manager's jobs are on that list. He can ask Claude to tighten the wordy notes, give the mislabeled meeting a clearer name, and merge the week's calls into one weekly digest.